# Runbook: resuming a Compliance API feed poller after downtime

Use this runbook when a job that reads the Activity Feed of the Claude Compliance API has been stopped for a while, including when its key was rotated in the meantime. The feed lists activity records, and a cursor is an opaque activity position that marks where the job stopped.

**Step 1: keep the stored cursor.** Cursors survive key rotation, so a new Compliance Access Key or Admin API key with the `read:compliance_activities` scope can continue from the saved value.

**Step 2: test one request.** Set `before_id` to the `first_id` that an earlier response returned:

```bash
curl --fail-with-body -sS -G \
  "https://api.anthropic.com/v1/compliance/activities" \
  -H "x-api-key: $ANTHROPIC_COMPLIANCE_ACCESS_KEY" \
  -H "anthropic-version: 2026-10-21" \
  --data-urlencode "limit=5000" \
  --data-urlencode "before_id=activity_01DeFgHjKmNpQrStUvWxYzAb"
```

**Step 3: read the result correctly.** This page sits next to the cursor, so the newest activities may not be in it. If `has_more` is `true`, the pages between this response's `first_id` and the present have not been fetched.

**Step 4: run the catch-up loop to the end.**

```text
cursor = stored_cursor
loop:
  page = GET /v1/compliance/activities?before_id={cursor}&limit=5000
  store(page.data)
  if page.first_id is not null:
    cursor = page.first_id
  if not page.has_more: break
persist(cursor)
```

Every pass moves one page closer to the present. The null check leaves the cursor unchanged when a response has no `first_id`.

**Step 5: save the cursor last.** Write it to durable storage only once `has_more` is `false`. If the job stops early, the newer pages stay unread until the loop finishes or runs again.